**Q: I'm new to Claude Code and my repo has an `AGENTS.md` file. Can Claude Code use that as project instructions?**

Yes. Claude Code ships with a built-in plugin, the agents-md mod, that reads `AGENTS.md` files as project instructions the way Claude Code reads `CLAUDE.md`. A mod is a Claude Code plugin whose behaviour lives in a hooks module.

One option, `instructionFiles`, controls it, and it takes four values:

- `claude-md`: only `CLAUDE.md` is loaded.
- `claude-md-or-agents-md` (the default): `AGENTS.md` files are loaded when the project has no instruction files of its own.
- `claude-md-and-agents-md`: every `AGENTS.md` is loaded beside `CLAUDE.md`.
- `managed-only`: the project's instruction files and the person's own are dropped, while the organization's managed `CLAUDE.md` and the engine's memory stay.